**Q: I'm new to protocol writing and working from the FDA-Clinical-Protocol-Template.md file in Anthropic's clinical-trial-protocol skill. Do I have to break results down by age or sex somewhere?**

You have to address it. The file is an asset of the clinical-trial-protocol skill in the anthropics/healthcare GitHub repository, and it offers a suggested format for NIH-funded Phase 2 and 3 trials run under an Investigational New Drug (IND) or Investigational Device Exemption (IDE) application. Section 9.4.7, Sub-Group Analyses, asks how the primary endpoint and the secondary endpoints will be analyzed by age, sex, race/ethnicity or other demographic characteristics. Where such analyses are not warranted, the protocol gives a justification instead. The template's example of that case is a study intervention only for use in men or children.